**Archiving a vault in the Claude API**

In the Claude API, a vault is the object that stores credentials for agents to use during sessions. The API represents it as a `BetaManagedAgentsVault` object. Archive a Vault is the beta endpoint that archives one of these vaults:

```
POST /v1/vaults/{vault_id}/archive
```

The request identifies its target through the URL. The endpoint has a single path parameter, `vault_id`, a string that holds the unique identifier of the vault being archived. A vault whose identifier is `vlt_011CZkZDLs7fYzm1hXNPeRjv` is therefore archived with a POST to `/v1/vaults/vlt_011CZkZDLs7fYzm1hXNPeRjv/archive`.

Three headers are defined for the endpoint, and each of them is optional:

| Header | Type |
|---|---|
| `anthropic-version` | string |
| `anthropic-beta` | array of AnthropicBeta values |
| `anthropic-workspace-id` | string |

When the call succeeds with status 200, the response is a `BetaManagedAgentsVault` object. Anthropic's example response for the endpoint looks like this:

```json
{
  "id": "vlt_011CZkZDLs7fYzm1hXNPeRjv",
  "archived_at": null,
  "created_at": "2026-03-15T10:00:00Z",
  "display_name": "Example vault",
  "metadata": {
    "environment": "production"
  },
  "type": "vault",
  "updated_at": "2026-03-15T10:00:00Z"
}
```

Seven fields appear in this example. The `id` field carries the vault's identifier, and `type` has the value `"vault"`. The `display_name` is `"Example vault"`, while `metadata` holds the pair `"environment": "production"`. The remaining three fields are `archived_at`, `created_at` and `updated_at`; the sample shows `archived_at` as `null` and gives the other two as timestamps.